A newsletter summarizer handles bad requests and rate limits from the Claude API, yet one morning it crashes on a server-side failure that no handler covered. The developer needs a final branch for API errors that were not named individually.

In the Anthropic Python SDK, that branch is `anthropic.APIStatusError`, placed after specific exceptions such as `BadRequestError` and `RateLimitError`:

```python
import anthropic

try:
    response = client.messages.create(...)
except anthropic.BadRequestError as e:
    print(f"Bad request: {e.message}")
except anthropic.RateLimitError:
    print("Rate limited")
except anthropic.APIStatusError as e:
    if e.status_code >= 500:
        print(f"Server error ({e.status_code}). Retry later.")
    else:
        print(f"API error: {e.message}")
```

Inside it, `e.status_code` decides the response. A value of 500 or above is a server error, so the summarizer should try that newsletter again later. For any lower status, `e.message` describes what went wrong.